**A Claude plan aimed at businesses**

Businesses that wanted to get more done by collaborating with Claude were pointed to a particular plan when Anthropic announced its Consumer Terms of Service changes effective May 1, 2024. Anthropic presented the plan as a recent addition at that time, with productivity for businesses as its purpose. The offering was called the Team plan.